**Letting one trusted login provider through**

An IT administrator, Tomasz, is evaluating a vendor's MCP server for his school district. Its login provider is one he trusts, but it deliberately advertises an identity that differs from its address, so the MCP Inspector stops with `Issuer mismatch in authorization server metadata`.

The setting he needs is **Skip issuer metadata validation**, a checkbox in Server Settings → OAuth Settings of the MCP Inspector. In the catalog file it is `oauth.skipIssuerMetadataValidation`. It is meant for an authorization server you trust.

The option applies to a single server, and the Inspector never turns it on for him. It relaxes metadata discovery only, so the RFC 9207 `iss` check on the authorization response still runs. If **Resource AS Expected Issuer** (`oauth.expectedIssuer`) is set for that server, the Inspector ignores the skip setting.